The `catalyst-calendar` skill in Anthropic's anthropics/financial-services repository lays out its workflow in five steps. Step 1 defines the coverage universe, the group of companies to follow. Step 2 gathers catalysts, the upcoming events for each company. Step 3 arranges them in a calendar view. Step 4 is a weekly preview, a forward-looking summary generated each week. Step 5 produces the output.